**I'm writing a runbook entry for `compliance_configuration_restricted` in the Claude Tag API. Does it always mean the same thing?**

It has two causes, both returned with status `403`. The first is a restricted compliance configuration, such as zero data retention. Under one, the API refuses every `POST` request, even a request that only clears a value. The second is a customer-managed encryption key (CMEK), under which the API can refuse some requests.

The action for your runbook is the same either way: ask the Anthropic account team what the organization can change. The message is "this organization's compliance configuration does not let Claude Tag store anything new". The Claude Tag API is in beta, for Claude Enterprise organizations only.